To make a car repair diagnostic assistant reconsider after each fault-code lookup, its developer built a workaround: end the conversation after every tool result, paste the findings into a fresh prompt, and start over so that the model reasons again.

That scaffolding imitates interleaved thinking, which Claude Platform already provides. Without interleaving, Claude thinks once, at the start of its turn. With it, Claude gets more chances: after each tool result it can think again, either before the next tool call or before the final answer.

On a supported model such as Claude Opus 5.6, interleaved thinking comes with adaptive thinking and is on by default in the Messages API. The developer can keep one conversation and return each `tool_result` along with Claude's previous response, sent whole with any thinking blocks. Claude determines which results need more thought.